Agent Platform access at the project level is the first prerequisite for Claude Models on Google Cloud (Google managed), the Claude offering operated by Google. A developer needs a Google Cloud project able to use Agent Platform, and Google Cloud's "Anthropic Claude models on Agent Platform" page gives the setup steps. The gcloud CLI, Google Cloud's command-line tool, is a further prerequisite, required for local development.